**Q: I've reviewed a lot of acquisition targets, and customer write-ups often bury the point. What does the S&P Global Corp Dev tear sheet put first about a target's customers?**

Customer concentration, meaning how much revenue comes from a few large customers. The S&P Global tear-sheet skill, in Anthropic's financial-services repository, calls it "the single most important signal" in the customer analysis of the Corporate Development (Corp Dev) tear sheet.

The test it poses is whether the top 5 customers account for more than 30% of revenue, a question the skill labels critical for acquisition risk. If the tools return any data on top customers or revenue concentration, the skill tells Claude to highlight it prominently.